Identifying an unlabeled part on the shop floor used to be manual work that took hours at one company. Its field technicians now take a photo of the part and get an identification from Claude within seconds, as reported by Anthropic's Lina Ochman. The company is an industrial systems integrator outside Dallas, cited in her September 10, 2026 article about the Claude SMB Tour.